# Worked Example: One Person, a Channel and a DM in Claude Tag

Priya's team uses Claude Tag, the second generation of the Claude app in Slack. Her morning shows how access and memory depend on where she talks to Claude.

**In a public channel.** Priya starts a thread and asks Claude about a release. A colleague, Marco, adds a follow-up in the same thread. Both messages go to one persistent session, shared for that thread. The earlier Claude in Slack spawned a session per request and had each user link a claude.ai account, whereas Claude Tag acts through one agent identity with org-level service credentials. This session uses the Claude Tag connectors that apply to the channel.

**Remembering.** Priya tells Claude to remember that releases are cut on Thursdays. The fact joins the channel memory, which holds what people told Claude to remember along with notes Claude writes itself. Each channel keeps its own entries. Because this channel is public, Claude can also save workspace notes from it, which Claude reads in every channel in the workspace.

**In a DM.** Priya earlier added Google Drive to her own claude.ai account under Customize > Connectors (`claude.ai/customize/connectors`). That makes it a **personal connector**, the same category as Gmail or a custom MCP server added there, and distinct from the connectors an admin adds for Claude Tag. A one-to-one DM uses her own account, so her Drive connector applies when she messages Claude directly.

**Back in the channel.** Priya wants Claude to use her Drive for a task of her own. Claude can use her personal connectors in a channel for her own tasks, after she allows it.